A brand's visibility, sentiment and rankings can be measured on traditional search engines and also on AI search engines. Proprietary performance metrics for all three measures, on both kinds of engine, can be retrieved from within Claude by a plugin in the Claude marketplace on claude.com. That plugin, as its own listing describes it, is the Conductor MCP server, a tool server that users add to Claude.